Whether the lesson is for K–2, grades 3–5, grades 6–8 or grades 9–12, the ELA plan a teacher receives is organized under the same five headings. It starts with At a glance, continues through Learning goal, Vocabulary & anticipated challenges and Lesson sequence, and finishes with If you adapt this lesson. This shared layout is specified in `references/ela.md`, the English language arts reference file of the `k12-lesson-plan-creation` skill in Anthropic's `anthropics/k12-teacher-skills` repository.